**What to request for each model under an existing zero-retention arrangement**

The request differs by model when an organization wants to skip 30-day retention and stay on legacy zero data retention (Legacy ZDR). For Claude Opus 5.6, it checks whether it is eligible. For any 5, 5.1 or 5.2 version of Claude Mythos or Claude Fable, it needs express authorization from Anthropic. For internal use of supported Covered Models (the name for this group) on Claude Models on Google Cloud (Anthropic managed), Claude Platform on AWS or the Claude API, an existing Legacy ZDR organization can apply for a data retention exemption.